Felix maintains an open-source MCP server for his climbing club's GitHub organization, where he is an Owner. His GitHub Actions job logs in without complaint using a classic Personal Access Token (PAT) with nothing ticked, yet he can only publish under his own name. He wonders whether adding `read:user` would help.

It isn't needed. On the MCP Registry, currently in preview, a bare classic token still authenticates, and it publishes to the personal namespace. The organization's namespace requires the `read:org` scope, which lets the registry read his role and confirm that he is an Owner. Felix should give the classic PAT `read:org`, skip `read:user` and add no repository scopes. He stores the token in the `MCP_GITHUB_TOKEN` secret, and since it is an organization token, it belongs on the `mcp-registry-publish` environment as an Environment secret.